**`domain_read_only` in the Claude Tag organization API (beta)**

In Anthropic's beta Claude Tag organization API, the error code `domain_read_only` means that the Bundle Domain is read-only. A Bundle Domain is an item held by a Bundle, with an identifier that starts with `apr_`. The error is returned with HTTP status 400. Its `details` value is a `BetaDomainReadOnlyErrorDetails` object, and the only field in that object is `error_code`.

```
details: BetaDomainReadOnlyErrorDetails
  error_code: "domain_read_only"
```